Five people at an engineering consultancy are drafting a response to a request for proposals (RFP) together in Slack. Proposal manager Amara can open the pricing data, which isn't provisioned to the whole channel, and the group is following each step of the draft as it happens.

According to Anthropic's September 24, 2026 announcement, a channel that relies solely on personal connectors suits closely supervised work, and collaboratively drafting an RFP response is its example. In Claude Tag (beta), Anthropic's product for adding Claude to a Slack channel, personal connectors are tools a user has connected to their own Claude account. Amara can ask @Claude to pull from pricing or other sensitive sources through her connector. One warning applies: anything Claude posts is visible to everyone in the channel. Review mode lets her see a response before the channel does.